To see how Cowork spending is spread among people or teams, a Team or Enterprise organization can query its exported OpenTelemetry data. The figure to track is the estimated USD cost recorded on API request events, named `cost_usd`. A per-user or per-team view comes from grouping those events by `user.account_uuid` or `organization.id`. Totals built this way are useful for trends but are only approximate; anyone who needs official billing numbers should consult the billing dashboard instead.